**Does the SDK retry `schema_enforcement_failed`?**

`schema_enforcement_failed` leaves the retry to you: the Claude SDK doesn't send the request again when a response stops for this reason. The stop reason can appear on models later than Claude 5.5 when structured output fails to match its JSON schema. Because the request itself is valid and can succeed, discard the response and resend from your own code, bearing in mind that server tools can run again.